**Matching a cap to a workspace**

Hana runs infrastructure for an agency and wants to know which of the company's workspaces a given spending cap covers. She reads effective limits through the Anthropic Terraform provider (currently a public beta), using its `anthropic_effective_spend_limits` data source.

The answer sits in the `workspace` variant. Every item that the data source returns has two nested attributes, `scope` and `source`, and both define a `workspace` variant with a single read-only String attribute named `workspace_id`. Its value is the tagged ID of the workspace the spend limit applies to.

```
items.scope.workspace.workspace_id
items.source.workspace.workspace_id
```

Since `workspace_id` is the only attribute in that variant, Hana matches rows to workspaces by ID. The shape is the same under `items.scope` and `items.source`, so the same attribute name works in either place.